Matching a trace to one entry in a Message Batch's results takes the request's `custom_id`, since that value labels the entry. The Claude API puts it on the batched request's OpenTelemetry span, `anthropic.messages.create`, as `anthropic.message.batch.request.custom_id`. To collect the spans of requests from the same batch, use the batch's ID, which the span holds in `anthropic.message.batch.id`. Both values are strings, added on top of the attributes that the span shares with the API's regular Messages span.